**A mistyped model name looks like a lost thread**

Error handling that resends the whole conversation on any 404 will misfire when the real fault is a model that does not exist, since the Claude API uses the same status for that case. For message threads (beta), a thread that can't be continued is identified by a code inside the error body, with no explanation of the cause attached. Replay only when `error.details.error_code` equals `thread_not_found`.